**Comparing the left, middle and right click tools in the Claude Messages API**

The `computer` toolset of the Claude Messages API includes a click tool for each of three mouse buttons. The table lists the button, the input type and the tool use block type, which is the object that represents a call to the tool.

| Tool | Button clicked | Input type | Block type |
|---|---|---|---|
| `left_click` | left | `ComputerLeftClickInput` | `ComputerLeftClickToolUseBlock` |
| `middle_click` | middle | `ComputerMiddleClickInput` | `ComputerMiddleClickToolUseBlock` |
| `right_click` | right | `ComputerRightClickInput` | `ComputerRightClickToolUseBlock` |

Their descriptions differ only in the button. All three treat location alike: the click happens at the specified (x, y) pixel coordinate, or at the current cursor position if `coordinate` is omitted. A `middle_click` with a coordinate clicks the middle button at that point, while a `right_click` without one clicks the right button where the cursor already sits. The same two options hold for `left_click` and the left button.

Three other mouse tools in the toolset work differently from these clicks. They are `left_mouse_down`, which presses and holds the left button, `left_mouse_up`, which releases it, and `mouse_move`, which relocates the cursor. Each also has a dedicated block type: `ComputerLeftMouseDownToolUseBlock`, `ComputerLeftMouseUpToolUseBlock` and `ComputerMouseMoveToolUseBlock`. All six blocks carry `toolset_name: "computer"`, and the `name` field states which tool was called.